The proof-draft step of the math-proof `siege` skill gives its judge sub-agent these files in the run directory `DIR`:

```
DIR/problem.md               the problem
DIR/notes.md                 running notes
DIR/summary.md               running summary
DIR/ledger.md                claims ledger
DIR/round{R}_q*.answer.md    round results, indexed in DIR/index.md
DIR/extra_q*.answer.md       answers to extra queries
```

The judge is told to read the problem, notes, summary, ledger and the final round's results first. The final round's results are the newest round answer files that `DIR/index.md` marks answered and not DEGENERATE. Earlier result files can be consulted by name.